A script that keeps building and evaluating needs a point at which to quit. One is completion, when no feature in the `test-results.json` contract file is still failing. Another is a stall, when a whole cycle changes nothing. A third is reaching a budget. The README of anthropics/cwc-long-running-agents lists these as the exits for its build/evaluate wrapper loop, and for stopping before any of them occurs it gives the command `touch AGENT_STOP`.